A commercial lawyer edits one definition in a long supply agreement and worries about which other clauses it affects. The same afternoon, a colleague asks when a customer contract renews.

Anthropic's article "Claude for the legal industry" lists three MCP connectors, links between Claude and legal software, for contract lifecycle and drafting. Definely suits the first problem: it gives live, deterministic access to contract structure, so Claude can resolve definitions, validate cross-references, map dependencies and run structural diffs that show how edits propagate across an agreement. Docusign suits the second: it connects Claude to agreement data to surface key terms like renewal dates and obligations, and to orchestrate agreement workflows from drafting through signature and post-signature management. Ironclad lets Claude access the contract repository and workflows and supports plain-language questions about contracts, with results automatically scoped to each user's permissions.